**Q: I'm building a chat product for customers. I assumed step one is the Claude Agent SDK and step two is figuring out where to host it. Right?**

Check another option first. For a customer-facing chat product, the Claude Cookbook's Agent SDK hosting guide (May 22, 2026) recommends looking at Claude Managed Agents before the Claude Agent SDK. Managed Agents gives you hosting, sessions and a UI out of the box, so you can skip most of the self-hosting work of containers, routing and session persistence. The Agent SDK remains the better pick when you need programmatic control, for example for batch jobs, internal tools or an agent embedded in your own backend.